A checkpoint's first line must equal, byte for byte, the origin you derived for your Access Transparency transparency log (beta): `axt.anthropic.com/<your organization UUID>`. This comparison precedes signature verification and everything else, and a difference means rejecting the checkpoint at once. The rule extends to a different checkpoint delivered inside an inclusion proof response. Check its origin line, check its signatures, and tie it into your history with a consistency proof. Only after all three may you verify anything against it.